A computer science student, Haruto, is building his first integration for a class project and has several files without a home: a manifest, a guide, some endpoint notes and a helper program. He wonders whether he can arrange them however he likes.

In the anthropics/claude-tag-plugins repository he cannot. Each plugin for @claude lives under `<service>/` and must follow this layout exactly:

```
<service>/
├── .claude-plugin/plugin.json
└── skills/<service>-api/
    ├── SKILL.md
    ├── references/
    └── scripts/
```

The file `.claude-plugin/plugin.json` is the manifest, holding the name, description and version. Inside `skills/<service>-api/`, `SKILL.md` is the connection guide and covers core operations. The `references/` folder holds full endpoint catalogs, which are read on demand. The `scripts/` folder holds executable helpers, where a plugin has them. Haruto's four kinds of file each map to one of these locations.